**When a generation gets interrupted, my error handler resends the partial text as the assistant turn. Should I rebuild that logic or just retry?**

Decide by what the user would notice. Resending partial text as the final assistant message is prefill, which returns a 400 error on Claude 4.6 and later models and Claude Mythos Preview.

If this is error handling or incomplete-response handling and a fresh attempt carries no UX penalty, retry the request.

Otherwise, move the continuation into the user message and include the final text of the interrupted response:

```text
Your previous response was interrupted and ended with `[previous_response]`.
Continue from where you left off.
```

Fill `[previous_response]` with the text where the output stopped. This pattern also covers continuing a partial completion or extending an earlier generation from its end.